A request for a recommendation in under 200 words drew 3,352–6,835 output tokens from Claude Opus 5.5 at the top setting, `max`, and 655–722 at `xhigh`. The lower settings came in at 450–578 for `high`, 540–569 for `medium` and 468–495 for `low`. Those ranges cover three runs of Anthropic's sweep over the Claude API's effort levels, which control token spending, and they shift with the prompt and the model used.